The edit went through, yet nothing seems different. Ingrid, who works on a sheet-music catalog search, changed the workspace on her saved `ant` CLI sign-in (a profile) and expected to see the new workspace's Claude API resources:

```bash
ant profile set workspace_id wrkspc_01... --profile catalog
```

Her commands still show only what belongs to the old workspace. This is the expected behavior. Setting `workspace_id` records the target workspace in the profile config, but it does not rebind credentials that were already issued. The token from her earlier interactive sign-in is scoped to the workspace it was issued for, and the CLI can only see resources there.

Signing in again under the same profile mints a token for the new workspace:

```bash
ant auth login --profile catalog
ant auth status
```

In the status output, the `(active)` workspace row shows which workspace won.